A developer at an agricultural equipment maker archives a zip file of every extension build, worried that the next upload overwrites the last. She also keeps a spreadsheet tracking which build dealers' support staff actually receive.

The Claude Enterprise Plugins API already tracks both things. Each upload of a plugin produces a new, immutable version, regardless of whether it arrives from the API, from claude.ai or from a Git synchronization. The history is listed at `GET /v1/organizations/plugins/{plugin_id}/versions`.

The plugin object carries two pointers that replace the spreadsheet:

```json
{
  "served_version_id": "pluginver_01Km7tL4pR9xF5sU2zV3jP6q",
  "latest_version_id": "pluginver_01Jd5sK2nQ8wE4rT6yU1iO3p"
}
```

`latest_version_id` names the newest version, and `served_version_id` names the one members are served. In this excerpt the values differ, so the newest build is stored but is not what staff are getting.